The worked example in the knowledge-wiki quickstart (anthropics/claude-quickstarts) is a real, completed take-private deal. Its documents are public SEC filings, fetched live from EDGAR and not included in the repository. Two small files, both marked as synthetic, stand in for internal documents. One of them gives an EBITDA estimate on a different basis from the figure the company reported, which lets the user watch the wiki keep the two numbers apart.